**Worked example: a rep and a planner using Infor Industry AI for Claude**

Consider two colleagues who work in Infor M3 and use the Infor Industry AI for Claude plugin. The scenario is illustrative, and the capabilities are those in the plugin's Claude marketplace listing.

A customer service rep receives a rush order with a requested date. The component for this is `m3-customer-service-rep`, which runs the rep's rush or expedited orders. It captures and creates the order and checks three things: credit, stock and supply. At the end, either the requested date is met or the component says honestly that it cannot be.

Suppose the rep comes across an unfamiliar credit-stop code along the way. That is a single question, which falls to `m3-foundation`. This component answers single Infor M3 questions and actions for any role, including what statuses, action messages, warning codes and credit-stop codes mean. If the rep were new to Infor Industry AI, it would also be the component that gets them started.

Meanwhile, a production planner wants to know which manufacturing orders (MOs) are in trouble. The `m3-production-planner` component identifies the MOs at risk and explains why, whether the cause is material, semi-finished goods, competing MOs or capacity. The planner is given options to fix each one.

Both people are working under the same two conditions, according to the listing. Everything runs on live M3 data, and every change, for the rep and the planner alike, sits behind an explicit yes.